A front-end intern has been asked to add one more graph to an existing sales dashboard and isn't sure what markup the graph needs or how the script finds its spot. The dashboard came from the `/build-dashboard` skill in the data plugin of Anthropic's knowledge-work-plugins repository, which draws charts with the Chart.js library. Each chart sits in this container:

```html
<div class="chart-container">
    <h3 class="chart-title">Monthly Revenue Trend</h3>
    <canvas id="revenue-chart"></canvas>
</div>
```

The `h3.chart-title` gives the heading and the `<canvas>` is the drawing surface, identified by its id. The skill's chart functions take that id as `canvasId`, fetch the drawing context, and return the chart object:

```javascript
const ctx = document.getElementById(canvasId).getContext('2d');
return new Chart(ctx, { /* type, data, options */ });
```

Her new graph needs its own container and a canvas id that matches the one she passes in.